**Q: Ruby SDK, `ArgumentError`, and all I changed was bumping `max_tokens` to 25,000. Claude Sonnet 5 allows far more than that, right?**

Right, Claude Sonnet 5 has a 128K output maximum, and the Claude API has no rule against your value. The refusal comes from the Ruby SDK, which raises `ArgumentError` when `max_tokens` is over 21,333 on a request that doesn't stream.

Two sibling SDKs apply the same threshold with their own error types: Python raises `ValueError` and TypeScript raises `AnthropicError`. The check applies only without streaming, so either stream the request or keep `max_tokens` at 21,333 or below. If you need one complete message, you can still get it from a stream.